A bike-share operator is refreshing the container image for its rider feedback sorter. The image carries Python 3.9 and a 0.x release of the Claude client library, and the engineer plans to bump the library alone.

Two things need attention first. The Anthropic Python SDK requires Python 3.10 or later, which rules out the 3.9 base image. Moving off a 0.x release also brings breaking changes, so existing calls should be checked against the v1 migration guide, which lists them at https://github.com/anthropics/anthropic-sdk-python/blob/main/MIGRATION.md.

On a new image with a supported interpreter, the package installs under the name `anthropic`:

```bash
pip install anthropic
```

That package provides synchronous and asynchronous access to the Claude API along with streaming.